**Q: We run legal operations and already know Spellbook's Word add-in. What does its autonomous contract management cover, start to finish?**

A: Spellbook's autonomous contract management moves agreements through an organization across their whole path. As Anthropic's case study describes it, the process starts the moment a salesperson requests an agreement. It continues through triage, review, and negotiation, and ends with storage and long-term monitoring. The case study called the feature recently launched and said it moves agreements through a company before anyone opens them. It differs from the Word add-in, where Spellbook's Claude-powered agents spot issues, negotiate terms, and revise an agreement directly in the document.